Seventy-two hours was the time a winner had to send back the requested information for a prize of four months of Claude's Max plan. Notice of the win arrived by email, along with instructions for claiming the reward. Winners were selected daily, but notification came only after the contest period was over. This claim process was part of the Claude 4 Invite Contest.